Work through the whole deployment when a self-hosted Claude Managed Agents console offers no risk detection. Consider access first: a custom authorization service turns it off, and so does a setup for several tenants or one that rejects calls lacking a workspace. Next, check the release and the `risk_detection.serve` setting. In the database, look for unapplied tables or missing privileges. On the network, every proxy must pass `/cma-server/console/features` along with the caller's `Authorization` header.